A finance analyst opens a fresh Python notebook to try summarizing vendor contracts with Claude. She has been adding libraries one at a time, each after an import fails, and would rather get everything in place at once.

The Claude Cookbook guide "Summarization with Claude" (August 7, 2024) installs its Python packages with one line:

```python
%pip install anthropic pypdf pandas matplotlib numpy rouge-score nltk seaborn --quiet
```

That command brings in eight packages. Among them, `anthropic` provides the client that talks to Claude, and `pypdf` is what the guide uses to extract text from PDF files. The packages alone are not enough, because the guide also requires a Claude API key. She passes that key to `anthropic.Anthropic(api_key=api_key)` when she creates the client in the same setup step.